The owner of a climbing gym wants her membership-admin agent to browse unsupervised but check with her before attaching a file or running a script. It is a Python agent on `claude-mythos-5-1`, using the SDK's browser toolset (beta).

Anthropic's `confirm` example gates by member name; in simplified form:

```python
import json

GATED = {"javascript_exec", "file_upload"}

def shown(value):
    return json.dumps(value, ensure_ascii=True, indent=2)

def confirm(context) -> bool:
    name = context.member
    if name not in GATED:
        return True
    detail = shown(context.input.to_dict())
    page = context.tab_url
    where = shown(page) if page else "a tab with no URL"
    return ask_user(f"Allow {name} on {where}?\n{detail}")
```

The developer writes `ask_user()` (TypeScript: `askUser()`). Name-only gating has a gap: a `navigate` to a `javascript:` URL runs script yet gets approved here. The driver must refuse such URLs; in Anthropic's example, the URL policy does so before `confirm` runs.